A board-game rules helper on Claude Fable 5.1 continues both its own chats and transcripts handed over by a publisher's separate organization. For its own chats, a diagnostic header says where the history changed; for the imported ones it says almost nothing.

That difference is expected. The `anthropic-thinking-prefix-mismatch` header accompanies some Claude API responses in which preserved thinking finds that a `thinking` block no longer matches its conversation. Its `pattern` field names the shape of the edit, in the same words as the request-diff script `prefix_diff.py`, and `changed_validated` gives the first changed path in the request. Both are hints. This detail is given only for blocks that your own organization created; for other blocks the header carries just the bare fact.

Anthropic has not published the header, and it may change or stop without notice, so diffing consecutive requests remains the way to detect edits.